An identity administrator at a logistics firm runs sign-in through Microsoft Entra ID. Her internal records key every employee on Entra's `oid` value, and she maintains a lookup sheet to match those records against the people who use Claude through the company's gateway.

The Claude apps gateway has a setting for this case. Claude Code 2.1.312, released October 27, 2026, added `oidc.user_id_claim` to the gateway. An id_token is the token an identity provider issues at sign-in, and each claim in it is a named field. The setting lets the gateway identify people by a claim other than `sub`, and the release note gave Entra ID's `oid` as its example. She sets `oidc.user_id_claim` to `oid`, and the gateway then identifies employees by the value her records already use.